**A colleague on Kubernetes sized their Claude Managed Agents server for dynamic workflows by setting `server.resources`. We self-host with Docker Compose, and I've been hunting for the matching setting. What should I change?**

On Docker Compose, you size the host machine itself. The `requests.cpu` and `limits.memory` keys under `server.resources` belong to the server values file used on Kubernetes, so your colleague's method isn't the one for your setup.

If your workflow runs often near 128 workflow agents at once, the per-server maximum with the default `scheduler.max_concurrent_turns`, choose a host that gives each server 4 vCPUs and 8 GiB of memory. Using the Files API adds 1 GiB to that. Dynamic workflows, where an agent's script starts many agents in the background, are in beta.